The Amplitude connector for Claude Tag gives Claude access to an organization's product analytics in Amplitude. Once an admin connects it, Claude can answer questions about funnel and retention numbers, event segmentation, a user's recent activity, and cohort sizes. This works in any channel where the connector is on. Claude authenticates to Amplitude with its own credential, which it holds for the organization, and does not use an individual person's credential for this connector.